A math or science teacher who says only "the OpenSciEd lesson on ecosystem dynamics", or who gives an Illustrative Mathematics grade, unit and lesson number, should not be asked for a file or a URL. Naming a curriculum lesson by title or position is enough, because the `find_curriculum_lessons` tool will fetch its materials in Step 2. The instructions therefore treat lesson identification as finished and send Claude straight on. The shortcut is limited to those two subjects and is labeled Scenario B3 in k12-lesson-differentiation, one of the skills in Anthropic's anthropics/k12-teacher-skills repository.